**Q: Is a line like "be thoughtful and thorough" actually harmful in a Claude prompt we're tuning against an eval, or just harmless padding?**

It has two costs: it uses tokens, and it dilutes the instructions that matter. A line like that is vague and unfalsifiable, since no transcript could clearly show it was disobeyed. In eval hill-climbing, where the prompt is edited round after round, such advice builds up like sediment unless something removes it. That something is the de-fluff pass, a sweep that strips out vague advice of this kind. It runs every round, so the filler doesn't accumulate across the loop.